A freelance videographer's VideoDB library has filled up with test uploads, old music files and indexes from finished jobs, and she wonders whether she can clear things out through Claude. The VideoDB connector for Claude includes seven deletion tools, listed on its marketplace page:

```
delete_audio
delete_collection
delete_image
delete_index
delete_scene_index
delete_understanding
delete_video
```

By their names they cover audio, collections, images, indexes, scene indexes, understandings and videos. For her cleanup, the test uploads correspond to delete_video, the leftover music to delete_audio, and the old indexes to delete_index and delete_scene_index.